While testing a live coding tutor, an engineer sees two odd streams. In one, the first event is delayed and names a model she didn't request. In the other, the explanation begins normally and a marker appears in the middle.

Both patterns belong to server-side fallback, the Claude API beta (header `server-side-fallback-2026-07-01`) that retries a refusal on another model. The timing of the refusal decides which one occurs.

If the refusal precedes all output, the first event waits until the fallback attempt starts. `message_start` then names the fallback model, and the `fallback` block, which marks the handover, comes ahead of the answer.

If the refusal lands partway through, `message_start` names the requested model. The open content block closes, the `fallback` block arrives, and the fallback model carries on. The tutor's stream handler should accept the marker in either position.